**Paycor WISE Assistant: time savings and insights, as listed**

Paycor WISE Assistant is a Claude plugin whose listing claims that it saves time by reducing context switching, meaning the movement between applications. The stated reason is that workforce information and Paycor process guidance can be accessed directly in Claude. The listing also says that users get answers and insights faster: they ask in plain language, retrieve authorized information, and summarize workforce trends or reporting insights.